**Q: We're drafting an implantable device study with the clinical-trial-protocol skill. Beyond adverse events and labs, what else goes into the safety analysis?**

Anthropic's clinical-trial-protocol skill (anthropics/healthcare repository) reports vital-sign outliers, for example systolic blood pressure >180 mmHg or heart rate >120 bpm. Where ECG or cardiac assessments apply, it reports the frequency of QTc (corrected QT interval) >480 ms or an increase >60 ms, and of LVEF (left ventricular ejection fraction) decline >10% or LVEF <50%.

Device trials add device-related complications: the frequency and type of device malfunctions, device-related infections, the need for device removal or revision, and a comparison to predicate device rates if those are available.